**Q: Bucket's ready. Do I add it in the Claude Console so EFS covers our support tool's requests?**

No. For Enterprise Frontier Safeguards (EFS, in beta) on requests that go through a software vendor's product, don't add cloud resources in the Claude Console. Ask the vendor how to set up your bucket and key. Your company holds both, and the vendor helps you set them up, connects them, and turns on EFS in its product.

Since the setup instructions come from the vendor, check with it about the bucket you already made. This step comes after you've confirmed the program requirements and accepted the terms in Anthropic's Verification Portal.